**We have a lot of offices and build machines. How many items fit in a Claude organization's IP allowlist?**

The maximum is 1,000 entries. IP allowlisting is the beta feature that accepts covered requests only from IP ranges you specify, and one list applies to the whole organization.

An entry doesn't have to be a single address. It can also be a CIDR range such as `203.0.113.0/24`, up to a width of `/8` for IPv4 or `/32` for IPv6. If your machines' public addresses share a range, one entry for that range uses less of the 1,000 than listing each machine.